**Q: Once I've injected the Zoom Virtual Agent script with my API key, I can attach listeners and open the chat on the very next line, right?**

Not according to the lifecycle in the virtual-agent skill of the Zoom plugin for Claude, which puts a waiting step in between. After the script is injected with the API key and env, the page waits for readiness in one of two ways: it waits for `zoomCampaignSdk:ready`, or it uses the `waitForReady()` method. Registering event listeners comes after that wait, as step 3, and control calls such as `open` or `show` follow as step 4. The skill joins the two readiness options with "or", so a page uses one or the other.